Priya maintains a research assistant built on the Claude Agent SDK for TypeScript, and her usage dashboard needs a row whenever a session ends up on a different model. She copied her handler's types from the event that precedes a switch, and her list of causes is too short.

The `PostModelSwitch` hook, a callback that fires after the session's model changes, fits this job. `PostModelSwitchHookInput` repeats the fields of `PreModelSwitchHookInput`, but its `source` adds `"auto"` and `"resume"` to `"command"`, `"picker"` and `"sdk"`. Her dashboard therefore has five values to handle.

```typescript
type PostModelSwitchHookInput = BaseHookInput & {
  hook_event_name: "PostModelSwitch";
  from_model: string;
  to_model: string;
  requested_model: string | null;
  source: "command" | "picker" | "sdk" | "auto" | "resume";
  context_tokens: number;
  prompt_cache_warm: boolean;
  cache_ttl: "5m" | "1h";
  estimated_cache_write_usd: number;
  pricing: "configured" | "catalog" | "default";
};
```

Because `requested_model` can be `null`, Priya makes that column nullable.